**Q: We use Bun, and our install hook runs fine on every laptop on the team. In a Claude Code cloud session it misbehaves, even though the registry host is allowed. What's different up there?**

The security proxy is the likely difference. In an Anthropic-hosted cloud environment, outbound traffic from the session's VM passes through a security proxy, and some package managers don't work correctly with it. Bun is one of them. This means a SessionStart hook (a command Claude Code runs when a session starts or resumes) that calls Bun can work locally and still have trouble in the cloud. Proxy compatibility is a separate matter from the domain allowlist, so an allowed registry host doesn't guarantee that the package manager works.